# Contributor Questions About tfcompat in the Anthropic Terraform Provider

**What is tfcompat?**
It is the breaking-change check for the Anthropic Terraform provider, the public beta provider that manages an Anthropic organization and Claude Managed Agents resources as code. Its code is in the `tools/tfcompat/` directory of the `anthropics/terraform-provider-anthropic` repository.

**When does it run?**
Every pull request goes through it. The continuous integration (CI) job that runs the check is named `breaking-changes`.

**Does it apply any Terraform configuration?**
No. tfcompat applies nothing, and it does its work offline.

**Does any kind of change require an update to tfcompat's own files?**
Yes. A contributor who adds a provider setting for AWS or Google Cloud should also add an entry to `tools/tfcompat/seeds.json`.

**Does the check catch everything?**
No, there are things that tfcompat cannot detect. They are described in `tools/tfcompat/README.md`.

**Where is the mechanism explained?**
The same file, `tools/tfcompat/README.md`, explains how the check works.

**Which names should a new contributor remember?**

| Name | Role |
|---|---|
| `breaking-changes` | CI job that runs tfcompat on each pull request |
| `tools/tfcompat/` | Directory that holds the check |
| `tools/tfcompat/seeds.json` | File that gets an entry for a new AWS or Google Cloud provider setting |
| `tools/tfcompat/README.md` | Explanation of the check and of what it cannot detect |